**Q: How are keyboard shortcuts written for the Claude API's beta browser tools, and how is "press these together" told apart from "press these one after another"?**

The action is `key`, with input type `BetaBrowserKeyInput`, and it presses a key or a key chord. Two separators carry the distinction you are asking about.

A plus sign combines modifiers with a key into one chord. The beta Messages reference gives "ctrl+a" and "cmd+shift+p" as examples, the second using two modifiers.

A space puts presses in sequence. "Backspace Backspace Delete" means Backspace, then Backspace again, then Delete.

In short, "+" joins keys into a single chord, while a space separates one press from the next.